Noor keeps Claude Code open in three terminals and an IDE window, all using a Google Cloud provider. When her credentials expire, she sees one window run the refresh while the others pause, and she wonders whether they have hung.

They are waiting on purpose. Her setting `gcpAuthRefresh` names a command that refreshes Application Default Credentials:

```json
{
  "gcpAuthRefresh": "gcloud auth application-default login"
}
```

When several Claude Code processes that share the same command and credentials find them expired at the same time, one process runs the command and the rest wait for that run. The wait has a limit: a process that has waited 60 seconds with a request pending runs the command itself. If Noor prefers no coordination between processes, she can set the environment variable `CLAUDE_CODE_DISABLE_AUTH_REFRESH_LOCK` to `1`.